The night before an annual review, a wealth manager asks for his prep document, and the risk platform returns an error when asked to look up the client's holdings. He expects a question about saving the portfolio once the lookup recovers, and none arrives.

That silence is by design in the `/pre-meeting` skill of Claude for Financial Advisors, Anthropic's plugin. If the analytics platform's security search itself fails, by refusing the call or answering with an error in place of the resolutions, no position can be keyed. With nothing to build, there is no save to request, and the skill tells Claude not to ask, not even as an offer that waits for the search to work. Claude proceeds as it would for a failed write, skipping the analytics for this prep, and the close names the failed search as the reason they are missing.